Three months after setup, a deputy general counsel has a new person approving letters and a dropped registration, and he needs his answers updated. The practice profile written by the ip-legal plugin's cold-start-interview skill (Anthropic's claude-for-legal repository) is a plain text file at `~/.claude/plugins/config/claude-for-legal/ip-legal/CLAUDE.md`. For quick changes like his, he edits it directly. Two commands cover other cases:

```
/ip-legal:cold-start-interview --redo
/ip-legal:cold-start-interview --check-integrations
```

The first runs a full re-interview, and the second re-checks what is connected. The skill says three sections are most often adjusted after first setup: enforcement posture, because teams often realize the real trigger differs from what they wrote; jurisdiction footprint, after a new filing or dropped registration; and watched marks, as the brand portfolio moves.